Between steps 7 and 9 of Chain 1, RFQ to quote, the claude-for-manufacturing plugin has to pass a description of a part from the design step to the hours step. On the sending side is either the `rfq-to-quote` skill, whose design step is step 7, or an estimator typing by hand; on the receiving side is the `quote-build` skill. The agreed shape for that handoff is the geometry estimate contract, version 1, kept with the plugin in anthropics/claude-plugins-official.